**Gating CI on skipped MCP servers in Claude Code**

To fail a CI job when an `--mcp-config` entry was rejected during a `claude -p` run, test one array in the `system/init` event and fail if it has any entries. Each entry describes a server skipped by config validation through `name`, `type`, and `message`, and the key is left out entirely when nothing was skipped. That array is `mcp_server_errors`. A skipped server won't be found in the companion array `mcp_servers`, which gives `name` and `status` for the session's MCP servers.